The arguments to hand to your function are found at `response.content[x].input` in a Python SDK response from the Claude API, where `x` is the position of a `tool_use` block. For a weather tool, that block might be:

```json
{"type": "tool_use", "name": "get_weather", "input": {"location": "San Francisco, CA"}}
```

If the tool was defined with `strict: true`, the `input` object holds inputs validated against the tool's schema by strict tool use.